**Q: So the news scan in Anthropic's morning-note skill only picks up announcements from the companies themselves, correct? Nothing from rival analysts or rumors?**

No, it is wider than that. In the News & Events category of its overnight scan, the morning-note skill from the earnings-reviewer plugin in anthropics/financial-services tells Claude to look for five kinds of item:

- M&A (mergers and acquisitions) announcements or rumors
- Management changes
- Product launches or regulatory decisions
- Analyst upgrades or downgrades from competitors
- Macro data or policy changes affecting the sector

Rumored deals and competitors' rating changes are both on the list, as are regulatory and macro developments that originate outside the covered companies.